# Pairing session: registering an Idira SWA workload in the Claude Console

Two engineers connect a Kubernetes workload, identified by Idira Secure Workload Access (SWA), to the Claude API through Workload Identity Federation.

**Noor:** Where do we start?

**Felix:** At `platform.claude.com/keys/workload-identity`. Click **Connect workload**, pick **New provider**, then **Custom OIDC**. We need a federation issuer, a federation rule and a service account for the workload to act as, so you need permission to create each of those.

**Noor:** Which URL does the issuer take? I have our trust domain's `jwt.discovery_endpoints.oidc_discovery_url`.

**Felix:** Drop the `/.well-known/openid-configuration` ending, and use discovery mode:

```json
{
  "name": "swa-prod",
  "issuer_url": "https://acme.secretsmgr.cyberark.cloud/api/swa/trust-domains/prod.example.com",
  "jwks": { "type": "discovery" }
}
```

**Noor:** How does the rule admit our workload and nobody else's?

**Felix:** `subject_prefix` holds the whole SPIFFE ID, and `audience` is Anthropic's API URL. spiffe-helper, which writes the SWA token to a file, asks for the same audience with `jwt_audience = "https://api.anthropic.com"` in `helper.conf`.

```json
{
  "name": "swa-prod-my-service-account",
  "issuer_id": "fdis_...",
  "match": {
    "subject_prefix": "spiffe://prod.example.com/k8s-nodegroup/ns/my-namespace/sa/my-service-account",
    "audience": "https://api.anthropic.com"
  },
  "target": { "type": "service_account", "service_account_id": "svac_..." },
  "workspace_id": "wrkspc_...",
  "oauth_scope": "workspace:developer",
  "token_lifetime_seconds": 600
}
```

**Noor:** So `issuer_id` points back at the issuer, `target` names the service account, and this example also picks a workspace, the `workspace:developer` scope and a 600-second lifetime.

**Felix:** Right. Once the wizard creates the rule it displays a test snippet. Copy the IDs from it; they become the workload's SDK environment variables, such as `ANTHROPIC_FEDERATION_RULE_ID`.

**Noor:** Could we script this next time?

**Felix:** Yes, the Admin API takes the same values.